**Our Managed Agents advisor is Claude Opus 4.8 and returns readable advice. Can the client assume text blocks forever?**

Don't hard-code that. In Claude Managed Agents (beta), whether advice is readable depends on the policy of the advisor model that your agent consults, and that policy can shift without any API change. Claude Opus 4.8 returns plaintext, but your client should process `text` blocks as well as `redacted` blocks, the `[{"type": "redacted"}]` placeholder that stands in for hidden advice.

Two related limits apply. The advisor's thinking is never exposed. Also, clients may not submit `redacted` blocks: any event you send that contains one is refused with a 400 validation error. Advisor models aren't available on Amazon Bedrock.